A consultant helping a client close vendor bills copies the number printed on a bill into the matching call and is told "One or more Bill IDs not found". The tres-invoice-bill-matching skill in the TRES Finance plugin for Claude Code explains the error. In the TRES `matchApAr` mutation, which links a sub-transaction to an invoice or bill, `matches[].entityId` must be the database `id` of the record. The human-facing `invoiceNumber` or `billNumber` is the wrong value, and a bill number looks up nothing.

The consultant should read the id from `erpBills.results[].id`, or from `erpInvoices.results[].id` for an invoice. Its type matters too, because `entityId` is an integer. Passing a string fails with a different message: "Int cannot represent non-integer value".